Observing a long agent run needs only a terminal when the agent's activity is all on disk, as it is in anthropics/cwc-long-running-agents. Notes sit in `PROGRESS.md`, saved work in git, screenshots in `screenshots`, and evidence reads in `.claude/.evidence-reads`, whose count resets to 0 after each gated write. In place of a dashboard, the README runs `watch` over each in a `tmux` grid:

```bash
watch -n 2 'tail -20 PROGRESS.md'
watch -n 5 'git log --oneline -8'
watch -n 5 'find screenshots -name "*.png" | tail -5'
watch -n 2 'wc -l < .claude/.evidence-reads 2>/dev/null'
```